How does a frontier orchestrator with cheap parallel workers compare with a frontier model working solo at matched rigor? One Claude Managed Agents tutorial in anthropics/claude-cookbooks measures this, handing the token-heavy web reading to the workers and keeping the solo run as a control. It meters each thread through `usage.list_cost` and sets a session `budget` as the fan-out guardrail. This study of orchestrator-pattern economics is the notebook `CMA_plan_big_execute_small.ipynb`.